**How do I prove that my agent is really reaching the MCP server through the grant, and not getting in some other way?**

Start with two tests, in this order, before agents rely on a workload authorization grant (beta, self-hosted Claude Managed Agents).

First, start a session whose only vault is the one holding the `wag` credential, and ask for an MCP tool. If the tool call waits for confirmation, confirm it. The session's events must include an `agent.mcp_tool_result` event containing the tool's answer.

Second, do the same thing with no vault. Now you need a `session.error` event that shows `no credential is stored` for that MCP server's entry.

Further tests, covering refused agents and refused scopes, come after these two.